**`sessions.archive` and `environments.archive` in Python**

`client.beta.sessions.archive` and `client.beta.environments.archive` are the Anthropic Python SDK calls that clean up after a Claude Managed Agents run. Both take an ID and the `managed-agents-2026-04-01` beta. Wait for the session to reach idle status first, then archive the session, then the environment. Here `client` is an `anthropic.Anthropic()` instance, `session` and `env` were created earlier in the run, and `wait_for_idle_status` is a helper from a separate `utilities` module.

```python
from utilities import wait_for_idle_status

BETAS = ["managed-agents-2026-04-01"]

wait_for_idle_status(client, session.id)
client.beta.sessions.archive(session.id, betas=BETAS)
client.beta.environments.archive(env.id, betas=BETAS)
```